The Yardi Matrix plugin for Claude includes six property tools among the 24 named in its Claude marketplace listing. One name begins with `get_`, two begin with `search_` and three begin with `fetch_`. The real estate plugin lists them as follows:

```
get_property_ids
search_properties
search_by_owner
fetch_property_unit_mix
fetch_property_demographics
fetch_financial_forecast
```